A partner at a buyout fund has fourteen companies in the portfolio and one question before the next meeting: where would artificial intelligence make the biggest difference? She uses Claude Cowork and wants a ready-made starting point instead of writing a prompt from nothing.

The `ai-readiness` slash command fits this need. It belongs to the private-equity vertical plugin in Anthropic's GitHub repository anthropics/financial-services, where vertical plugins bundle skills, slash commands and data connectors by financial-services vertical. The file is `plugins/vertical-plugins/private-equity/commands/ai-readiness.md`, and it states its purpose in one line:

```
description: Scan the portfolio for the highest-leverage AI opportunities
```

She can install the vertical plugin on its own. The repository's README says that nothing in it constitutes investment advice and that outputs are drafts for review by a qualified professional, so she remains responsible for verifying what the scan produces.